**Design note: prompt cache duration for two Claude Haiku 5.5 services**

*Context.* Both services call Claude Haiku 5.5 on the Claude API with prompt caching, which offers a default 5-minute lifetime and a 1-hour lifetime with a higher write price. Service A is an automated loop whose turns arrive seconds apart. Service B handles conversations where most pauses longer than 5 minutes stretch over several hours.

*Which rules apply.* Claude Haiku 5.5 follows the general any-model rules. Keep-alive requests, which replay a request to refresh the 5-minute cache, are not part of this design. Cache reads never cost more than a tenth of the input price, and Claude Haiku 5.5 is at that ceiling with 0.1x. Claude Opus 5.5 and Claude Sonnet 5.5 read at 0.05x, so by list prices a keep-alive on Claude Haiku 5.5 costs twice as much relative to the input price.

*Service A: 5-minute default.* Turns seconds apart call for the default on every model. Anthropic's no-pause tests found it about 19% cheaper than 1 hour on Claude Sonnet 5.5 and about 15% to 18% cheaper on Claude Opus 5.5.

*Service B: 5-minute default.* The default is also the choice once about 60% or more of the pauses longer than 5 minutes run past an hour. Such a gap expires either duration, and the 1-hour setting would then re-write the cached prefix at its higher price.

*Constraint.* Each conversation gets its duration when it starts. In Anthropic's test, adding the first 1-hour turn to a conversation cached at 5 minutes caused one full re-write of the prompt. On Claude Opus 5.5 at 100,000 tokens, that turn cost $0.80 USD, while a turn that read the cache cost $0.02 USD of input.